The `pptx` skill in Anthropic's anthropics/skills GitHub repository, a set of instructions Claude loads for PowerPoint work, gives fixed numbers for slide spacing. Margins must be at least 0.5", and content blocks sit 0.3" to 0.5" apart. Slides should keep some breathing room rather than have every inch filled. The skill counts randomly mixed spacing as a common mistake, so Claude is told to choose either 0.3" or 0.5" gaps and apply that choice consistently.